A recruiting firm books every interview under one coordinator's Zoom login, and on busy days new meetings stop being created after the hundredth. Its cleanup job also throws errors when it sends several deletions for the same person at once. The Zoom plugin's rate-limits reference in Anthropic's knowledge-work-plugins repository addresses both problems.

When meeting creation fails at 100/day, the cause is a per-user limit, and the fix is to use a different host. The limit covers meeting and webinar create and update operations for all IDs hosted by a specific user, and it resets at 00:00 UTC.

Concurrent DELETE errors are fixed by serializing DELETE operations on the same user, meaning each one is sent only after the previous one completes. Zoom allows only 1 concurrent DELETE on the same userId.